# Troubleshooting: the Claude API returns 401 to a browser app

**Symptom.** A web page calls the Claude API directly and receives status 401. The same API key works from a server.

**Ordinary meaning of a 401.** The type `authentication_error` normally signals a bad credential, such as an API key that is malformed, revoked or expired. Claude Platform on AWS adds two more candidates: your AWS credentials and the SigV4 signature. On Claude Models on Google Cloud (Anthropic managed), the Google Cloud credentials can be at fault.

**The exception.** Read the start of the error message. If it begins `CORS requests are not allowed for this Organization`, the credential is not the cause. Browsers add an `Origin` header to the request, and a setting on your organization or workspace refuses requests that come straight from a browser.

**What the rest of the message tells you.** The message has one of two endings:

| Ending | When it appears |
| --- | --- |
| `because of custom retention settings` | Only for data retention arrangements, such as zero data retention (ZDR) |
| `because of its settings` | For any other setting that blocks browser requests |

**Fix.** Both endings lead to the same remedy. Nothing you alter in the browser's request will get it accepted, and issuing a new key addresses a problem that you do not have. Have the page call your own back end, and have that back end send the request to the Claude API.

If the message does not begin with the CORS text, return to the credential checks for your platform.